**We already have access to Claude on Google's Agent Platform. Since it's all Google credentials anyway, that access covers the Anthropic managed offering too, doesn't it?**

The credential type is shared, but the access grant is not. Claude Models on Google Cloud (Anthropic managed) and Claude Models on Google Cloud (Google managed) both authenticate with Google Cloud credentials, Application Default Credentials included. Each offering, however, has its own IAM roles, and you grant them separately.

Your existing access to the Google managed offering comes from Agent Platform IAM roles. For the Anthropic managed offering, the roles that grant access are these three:

```text
roles/claude.admin
roles/claude.user
roles/claude.viewer
```